**Is Enterprise Frontier Safeguards generally available, and can its data go in our own bucket?**

*Our platform team assumed EFS had already reached general availability. We'd also like to point it at storage we own. Is either true?*

The first assumption is wrong: Enterprise Frontier Safeguards (EFS) is in beta. What governs your use of it is your agreement with Anthropic, for example the Internal use only terms, the [Commercial Terms of Service](https://www.anthropic.com/legal/commercial-terms), and the [Service Specific Terms](https://www.anthropic.com/legal/service-specific-terms).

On storage, yes. A workspace can use customer-owned storage with EFS, which means a bucket that belongs to you, in either Amazon S3 or Google Cloud Storage. After a workspace is using one, you can check its status, fix it if it stops working, and change it or stop using it.